# Troubleshooting: `Request too large` in Claude Code

**Meaning.** The raw request body went over the API's 32MB limit before tokenization. Large pasted content, tool results, or attachments are the usual causes. The context window is a separate limit.

**Why the wording varies.** When the request went straight to the Claude API and the API itself rejected it, Claude Code measures the conversation and phrases the error according to whether recovery can work. Requests that travel through a proxy, gateway, or cloud provider produce the general message.

**General message**

```text
Request too large (max 32MB). Accumulated images and attachments in the conversation pushed the request over the limit. Run /compact, or double press esc to go back and remove attachments.
```

Run `/compact`, which drops the accumulated images and attachments.

**Measured message: images or documents**

```text
Request too large (max 32MB; 20.1MB of about 33.4MB is images or documents).
```

Images or documents pushed the request past the limit, and Claude Code retries with them stripped.

**Measured message: the messages alone**

```text
Request too large for the API's 32MB request limit
```

Here the messages by themselves exceed the limit. The error says `compacting cannot make it fit`, and Claude Code makes no retry. Press Esc twice to step back past the turn that added the large content, or run `/clear` for a fresh start. In non-interactive mode, the error instead tells you to reduce the input or start a new session.

**Quick rule.** Look for the phrase `compacting cannot make it fit`. If it is present, use Esc twice or `/clear`. If it is absent, use `/compact`.